**Q: I'm new to this and going through the memory tools that Terraform shows for our Bedrock agent. Only `memory_write` actually writes, and the others just look things up, don't they?**

No, four of the seven tools write. In the `memory_toolset_20261030` toolset, as exposed by the `anthropic_beta_bedrock_agent` data source of the Anthropic Terraform provider (public beta), the writing tools are `memory_write`, `memory_str_replace`, `memory_append` and `memory_delete`. The reading tools are the remaining three: `memory_list`, `memory_read` and `memory_search`. Note that `memory_delete` is classed with the tools that write. The data source reads a Managed Agents agent on Amazon Bedrock, and these identifiers are the values of `name` in the entries of `tools.memory_toolset_20261030.configs`.